**My manager wants to know which of our Claude projects people really use. What numbers would I get for each project from the analytics API?**

Get Chat Project Usage (`GET /v1/organizations/analytics/apps/chat/projects`, for Claude Enterprise organizations, with a `read:analytics` key) returns rows in a `data` array. Each row names the project with `project_id`, a tagged identifier such as `claude_proj_...`, and `project_name`. Three fields report activity:

- `message_count` is the number of messages sent in the project on the requested day.
- `distinct_user_count` is the number of distinct users. In date-range mode it is an exact distinct count over the window, never a sum of daily values.
- `distinct_conversation_count` is the number of distinct conversations, and it is null on aggregated rows where a distinct count cannot be computed.